**`bootstrapUrl`**

`bootstrapUrl` is a string key in Claude Desktop's configuration, present since version 1.10628.0. It holds the HTTPS endpoint of a bootstrap server, which returns a per-user JSON config overlay. Values in that response override local settings and become read-only. Set the key in an MDM profile or the local configuration file, because Claude Desktop ignores it inside a bootstrap response. The address below is a placeholder.

```json
{ "bootstrapUrl": "https://config.example.com/bootstrap" }
```